Code that assumes `content[0]` holds Claude's reply can pick up the wrong block after adopting the `mcp-client-2026-09-15` beta header, on the Claude API or Claude Models on Google Cloud (Anthropic managed). Whenever the API had to fetch tool lists from MCP servers, the response opens with extra blocks, one for each server fetched: two servers fetched means two leading blocks to skip. Those blocks are named `mcp_tool_listing`.